**No CMEK, so are our connector counts complete?**

*I heard that connector numbers in the Claude Enterprise Analytics API run low only for organizations with customer-managed encryption keys. We don't use them. Are we in the clear?*

Not automatically. Customer-managed encryption keys are one cause, and some other data-handling restrictions have the same effect. Under either, these numbers can be low on any date:

- `distinct_connectors_used_count` in user activity
- `distinct_user_count` in connector usage
- `unclassified_call_count` in connector usage

To learn whether such a restriction applies to your organization, ask your Anthropic account team. Regardless of restrictions, the same three numbers also omit most connector use in Cowork cloud sessions for dates before December 14, 2026.